Yusuf is wiring a browser agent for a real-estate research tool. A freshly opened blank tab has no heading or address yet, and he is unsure what to report for it or where tab identifiers should come from.

In the Claude Messages API, a `browser_state` block, returned in `tool_result` content after a browser toolset member call, describes each open tab as an entry in its `tabs` array. The `tab_id` is assigned by the caller, so Yusuf's code chooses it; it must be unique within the inventory and 1 to 4096 characters long. The page `title` and `url` can each be up to 4096 characters and may be empty. The `active` boolean is optional, though exactly one entry in a non-empty list is marked `active: true`.

```json
"tabs": [
  {"tab_id": "listing-1", "title": "Two-bedroom flat", "url": "https://example.com/1", "active": true},
  {"tab_id": "blank-2", "title": "", "url": ""}
]
```